The variance draft a divisional controller gets from Claude Cowork doesn't sound like his team's usual write-up, and he worries about being asked in the review for a cause the spreadsheets never showed. Two small habits improve the draft.

For the style problem, he drops last quarter's commentary into the working folder that Cowork reads from. With an example to follow, Cowork matches its structure and voice.

For the second worry, he adds one instruction to the prompt:

```
flag any line where the driver isn't clear from the data
```

A driver is the cause behind a movement. The flagged lines tell him exactly where to dig before the review meeting.